# Homebrew, npm and the Desktop app: three install routes and their errors

Claude Code can reach a machine by several routes, and the package-manager routes have error messages of their own.

## Homebrew

Homebrew distributes Claude Code as a cask, its term for this kind of package. `Cask 'claude-code' is unavailable: No Cask with this name exists` goes away after updating Homebrew itself. `Cask 'claude-code@latest' is not installed` has another remedy: upgrade whichever cask you actually installed.

## npm

Four messages belong to npm installs:

- `Error: claude native binary not installed` asks you to complete the npm install.
- `npm skipped the install script` is an issue with npm 12 installs.
- `npm error code ENOTEMPTY`, seen during an update or reinstall, clears once the leftover package directory is removed.
- `Native package "<name>" not found in full` calls for freeing space if the disk is full and then running the install again.

Windows adds a related message. `running scripts is disabled on this system`, also reported as `PSSecurityException`, is resolved by allowing the npm shims to run. Two more Windows symptoms are worth telling apart from it: a file that `is being used by another process` is fixed by clearing the downloads folder and retrying, and an install command that prints script text without installing anything is fixed by running the complete command.

## The Desktop app

For someone who would rather skip the terminal, the Claude Code Desktop app provides installation and use of Claude Code through a graphical interface. On macOS and Windows it is a download that needs no command-line setup. Linux is the exception, because there the app is installed with apt.